**Token streaming in the assistant-ui × Claude Managed Agents quickstart**

The assistant-ui quickstart in the anthropics/claude-quickstarts repository is a spreadsheet analyst in a browser chat. Each conversation is one Claude Managed Agents session, a server-side record of the transcript that emits every step as an event. A reducer, a pure function in `lib/managed-agents/reducer.ts`, turns those events into chat messages.

When the app opens the live event stream, it asks for previews of two event types:

```
event_deltas: ["agent.message", "agent.thinking"]
```

A reply then arrives in three stages. The session sends `event_start`, follows it with `event_delta` text fragments while the model writes, and finishes with the buffered `agent.message`. The reducer adds each fragment to the text part and reconciles it against the buffered event when that lands. A preview is always a verbatim prefix of its final message.

These token previews are part of the 2026-07-01 Managed Agents update and are gated per organization. They are best-effort and are never persisted. An organization without the streaming gate runs the same code path and receives each reply whole. On the client side, previews require `@anthropic-ai/sdk` 0.109.0 or later, the first release to include `event_deltas` and the session event helpers.

The second event type behaves differently. According to the quickstart's README, `agent.thinking` is a progress signal that carries no reasoning text in the current API. The app renders it as an empty reasoning part, so assistant-ui's chain-of-thought group shows "thinking" activity without any invented content. The README's warning to developers is direct: "Don't promise streamed reasoning text; the API doesn't send it."